# Where rate limits apply in the Message Batches API

The Message Batches API, Claude Platform's interface for asynchronous processing of Messages requests, is rate limited along two separate lines. The first covers HTTP requests made to the Batches API itself. The second covers the number of requests within a batch that are waiting to be processed. A developer planning a large job has to account for each of them.